**Q: An employee left today and I deprovisioned them in our identity provider. Do I have to pull their Claude connector access separately? We use IdP-managed auth.**

Deprovisioning someone in your identity provider removes their connector access at the same time when the connector uses IdP-managed auth. That is the option of Claude's Enterprise-managed auth (Team and Enterprise plans) in which the identity provider signs users into connectors. One exception concerns sessions that are already open: an existing session ends only when the connector's access token expires or is revoked. Token lifetimes are managed by the connected authorization server and your identity provider, so those systems determine how long an existing session can last.